**Questions and answers on adopting Claude Messages API streaming**

*Is streaming a beta feature?*
No. It has stable status on the Claude API, Microsoft Foundry, Claude Platform on AWS, Amazon Bedrock, and both the Google managed and Anthropic managed versions of Claude Models on Google Cloud.

*Will a plain server-sent events (SSE) parser work on all of them?*
Amazon Bedrock's `bedrock-runtime` endpoint is an exception. Streaming there is stable, but the endpoint does not stream plain SSE.

*Which streaming options do the Anthropic SDKs provide?*
The TypeScript and Python SDKs each offer several ways to stream, and Python allows sync as well as async streams. In the PHP SDK, streaming goes through `createStream()`.

*What is the shortest Python route to a complete response for a large-output request?*
Open a stream and ask for the final message, then read the text blocks:

```python
import anthropic

client = anthropic.Anthropic()

with client.messages.stream(
    max_tokens=128000,
    messages=[{"role": "user", "content": "Write a detailed analysis..."}],
    model="claude-opus-5-6",
) as stream:
    message = stream.get_final_message()

for block in message.content:
    if block.type == "text":
        print(block.text)
```

*Where does the `input_transformations` array appear in a stream?*
It appears when the request uses the `thinking-binding-controls-2026-08-01` beta header, inside the `Message` object of `message_start`, the event that opens the stream. If a server-side fallback occurs partway through, the array shows up again in the final `message_delta` event, this time with the serving model's entries.